**My teardown script does everything through the customer's own Claude Platform workspace: archive it, then delete the attached user profile. See a problem?**

Yes, the final call has no working route. Archiving a workspace stops all requests through it, and that can't be undone. Yet the archive has to come first, because the API refuses to delete a user profile with a `400` while it's attached to a workspace that isn't archived.

Send `DELETE /v1/user_profiles/{id}` through a different workspace that isn't archived, with credentials for the organization that created the user profile. If that request returns a `400`, follow its message, which can give a time to wait before you retry.